**Troubleshooting: Update Bundle Repositories refused my list**

*Applies to:* the Claude Tag API, in beta for Claude Enterprise organizations. A Bundle's write access list is `repositories`, and its read-only list is `read_only_repositories`.

*Symptom:* the update fails and neither list changes. That outcome is expected, because one refused entry means that nothing from the request is stored. Check these causes.

**An added entry doesn't qualify.** "Added" means absent from the same list in a current read. The term is broader than it sounds: replacing `acme/*` with the narrower `acme/api` is an addition, and so is a name that only an older read returned. Every added entry has to be in a connected GitHub organization, and an entry naming a single repository needs the GitHub App to reach that repository.

**A wildcard overlaps a repository.** The write access list can't contain `owner/*` together with a repository of that owner. Keep one or the other.

**The two lists collide.** Within one request, the read-only list can't name a repository covered by the write access list.

**Only one list was sent for a move.** An added entry can't cover a repository that the Bundle holds in the list you didn't send. Include both lists.

**A name is out of date.** The error depends on what happened on GitHub:

| Change | Result |
| --- | --- |
| Repository renamed | `400` with `repository_renamed` |
| Repository transferred to another connected GitHub organization | Can return `repository_renamed` |
| GitHub organization renamed, former `owner/*` sent | `repository_not_available` |

Former names aren't always refused. Exceptions exist when something else has taken the name, and an accepted former name can grant access to a different repository than you intended.